**The recommended way to add query data to an scVI reference**

Extending a trained scVI reference with new (query) cells takes three calls when the reference model is reused rather than retrained from scratch: prepare the query against the reference, load it into a new model, and train for up to 200 epochs.

```python
scvi.model.SCVI.prepare_query_anndata(adata_query, reference_model)
extended_model = scvi.model.SCVI.load_query_data(adata_query, reference_model)
extended_model.train(max_epochs=200)
```

The scArches guide (single-cell architecture surgery) in the scvi-tools skill of Anthropic's bio-research plugin marks this route as recommended and lists it as Option A of its model surgery workflow.